A consultant has two client templates in one folder and needs to see every slide design in each before deciding which to use for each part of a report.

The pptx skill in Anthropic's anthropics/skills repository picks template layouts with a thumbnail grid:

```bash
python scripts/thumbnail.py template.pptx template-thumbs
```

This writes a labeled grid of every slide to `template-thumbs.jpg`, split into `template-thumbs-N.jpg` past 12 slides, and prints the files it created. The second argument should always be passed and named after the deck. It defaults to `thumbnails`, so running the script on both templates without it would silently overwrite the first deck's grids.

The script accepts only `.pptx`, so a `.potx` template must first be copied to a `.pptx` name. The grid is for template analysis only; visual QA needs full-resolution renders.